**Worked example: a scheduled report with `anthropic_beta_deployment`**

This configuration for the Anthropic Terraform provider deploys a Claude Managed Agents agent on a recurring schedule. The IDs, the name and the prompt are sample values.

```terraform
resource "anthropic_beta_deployment" "example_beta_deployment" {
  agent          = { agent = { id = "agent_011CZkYpogX7uDKUyvBTophP" } }
  environment_id = "env_011CZkZ9X2dpNyB7HsEFoRfW"
  initial_events = [
    {
      user_message = {
        content = [
          {
            text = { text = "Compile yesterday's orders into report.md." }
          },
        ]
      }
    },
  ]
  name = "Daily order report"
  schedule = {
    cron = {
      expression = "0 9 * * 1-5"
      timezone   = "America/Los_Angeles"
    }
  }
}
```

All four required arguments appear: `agent`, `environment_id`, `initial_events` and `name`. The values are nested attributes. The outer `agent` wraps an inner `agent` object containing the `id`, and that object may also carry a `version`, which the example leaves out. The agent it points to has to exist and cannot be archived. Each initial event nests in a similar way, from `user_message` to `content` to a `text` object with its own `text` string.

The only optional argument here is `schedule`. With it, the deployment fires automatically on a recurring cron schedule. Once `schedule` is set, both the expression and the timezone must be given, and the example places them inside `cron`.

No `budget` is set, so the sessions that this deployment creates have no spend cap of their own. Adding one would copy an enforced spend ceiling onto each session at the moment it is created. The amount is written in cents, which makes "500" equal to $5, and the ceiling covers a single session. It does not add up spending across the scheduled runs.